Users often refer to a document by name and leave out its address, as in "read the README from the anthropics/anthropic-sdk-python repository." For Claude to handle such a request through the Claude API, the developer enables two tools together. Claude first runs web search to find where the named page lives, then passes the result to web fetch, the tool that retrieves full page and PDF content. This locate-then-retrieve behavior depends on both `web_search` and `web_fetch` being enabled.